A shared helper function at a pet-insurance quote assistant loads one credential for every administrative call. It was written for onboarding broker clients, and a developer now plans to call it when registering a broker's own storage bucket.

Enterprise Frontier Safeguards (EFS) on Claude Platform separates the two. The calls that register and activate a customer-held bucket, including `POST /v1/organizations/external_storage`, are those in the Admin API steps for customer-owned storage. They take the credential described there: under "Authenticate your requests" for Amazon S3, or "Authenticate your Cloud Storage requests" for Google Cloud Storage. The credential for onboarding calls is the wrong one.

The developer leaves the helper for onboarding and gives the bucket calls their own credential, obtained by following the authentication steps for the broker's cloud.